**Rounding of `list_cost` in Claude Managed Agents**

`list_cost` is the figure that a Claude Managed Agents (beta) session and its events report for consumption priced at public list rates. It is given in whole cents, rounded to the nearest cent. Budget enforcement does not work from this rounded number; it uses the exact, unrounded list cost. A reported `list_cost` can therefore read as much as half a cent above or below the amount that enforcement sees.